**Q: Am I right that one run of Chain 5 in Claude for Manufacturing gives me two separate pages rather than a combined one?**

Yes. Chain 5 produces two command-center pages from a single run. The Quality page takes the corrective action record, and the Supply Chain page takes the supplier signal. The plugin's `command-center.md` rules treat them as separate artifacts with separate audiences, and it rules out a single page with two sections. The two also differ in kind: Quality is a live dashboard called the Quality Register, while Supply Chain is an offered page that the user places.